A self-hosted Claude Managed Agents server is a Managed Agents server that you run yourself instead of calling the hosted service. It uses the same routes, event stream, and error format as the hosted service, so the SDK works with both. Matching interfaces don't mean matching features, so check an application against the differences between the two before you move it. To request access to self-hosted Claude Managed Agents, contact your Anthropic account team.